The platform is the deciding factor for a Claude customer on Enterprise Frontier Safeguards (EFS, a beta Zero Data Retention offering), while an exemption is the deciding factor for a customer on Legacy ZDR. The program in question is the Cyber Verification Program. EFS customers can use it on some platforms. Legacy ZDR customers must hold a data retention exemption that covers it.